Conventional Commits is the format for commit subjects and PR titles in the anthropic-sdk-typescript repository. Its `CLAUDE.md` gives `feat(scope):`, `fix(scope):`, `chore` and `docs` as examples. A `!` or a `BREAKING CHANGE:` footer marks the release as breaking, which means a major version, or a minor version below 1.0. Only a maintainer adds either marker.